**`claude mcp add --scope project`**

`claude mcp add --scope project` changed in Claude Code 2.1.327 for one shape of `.mcp.json` file. When that file lists its MCP servers at the top level and has no `mcpServers` key, the command now stops. It does this instead of overwriting the file.

```bash
claude mcp add --scope project
```